With the SAP MDK Server plugin, a developer can both build and modify SAP Mobile Development Kit (MDK) applications with AI assistance. According to its Claude marketplace listing, this Model Context Protocol (MCP) server covers four kinds of work: schema lookups, action validation, rule editing and project scaffolding.